Datapack-builder, a skill in Anthropic's Investment Banking plugin that builds Excel data packs from deal documents and filings, states in its description where it applies. Four uses are named: M&A due diligence, private equity analysis, investment committee materials, and standardizing financial reporting across portfolio companies. The description also sets two exclusions in these words: "Do not use for simple financial calculations or working with already-completed data packs."